"Don't let infrastructure slow down your agent build," an Anthropic article, suggests a simple four-way split of ownership for enterprise agent projects. The team building the agent owns the evaluation harness and the observability platform. System owners own the MCP servers in front of their systems and the capacity behind them. Security and data governance own access and retention. The business owns the test set and the expert time needed to review results.